A customer of a coffee-subscription shop emails: "I logged in with my Claude account. Is there an ongoing link between you and it, and who can cut it?" The shop's app asked for offline access during that login, so that it could get new ID tokens later.

On Claude Platform, signing in with Claude (a Beta Service) has a name for that link. When a sign-in includes offline access, it makes a sign-in connection. The developer's reply can say that the connection exists and that both sides control it: the customer can end it, and so can the shop's developer.

The reply can also mention two limits. Approving the sign-in didn't let the shop use Claude on the customer's behalf or bill them, and the shop never received their Claude credentials.